Before meeting a specific partner, a partner-relationship manager may want key stats from the last 30 days, the topics the partner will want to discuss, and the points the manager should raise. The EULER for Partner Managers plugin in the Claude marketplace puts these into a pre-meeting briefing, described as a 30-second read. The skill that generates it is `partner-briefing`.